**Server can't find my mounted files after a Compose upgrade from 0.15.0**

*Hi all! I run self-hosted Claude Managed Agents 0.15.0 on Docker Compose with a few Compose files and mounts that I added myself. I copied them to the new release unchanged, and the server doesn't see my files. What moved?*

The new release puts its Compose files one level down, in `compose`, and its paths inside containers differ. Anyone upgrading from 0.15.0 or earlier with their own Compose files or mounts needs these edits in the new `.env`, `compose.config.yaml` and Compose files:

- Relative paths in your own Compose files: `./bin`, for example, becomes `../bin`.
- The server's service in your own Compose files: `cma-onprem` becomes `cma-server`.
- Container paths: `/etc/cma-onprem/` becomes `/etc/cma-server/`, and `/run/cma-onprem/` becomes `/run/cma-server/`.

Until those are changed, the server can't locate your files.